**Two gaps compared: one with a fix, one accepted for now**

The `examples/run1-webshop` directory of anthropics/oncall-kit is an invented setup run, complete across its phases, for the `#checkout-oncall` channel of a web shop that does not exist. It covers payments and checkout, and deliberately not CI, to demonstrate that the kit finds a team's own failure classes. Its `STACK.md`, the file that maps capabilities to connections, lists two gaps, and they end in different ways.

| | Pager gap | Synthetic-checkout gap |
|---|---|---|
| What is missing | The read-only pager key can read incidents, but listing services returns a 403. | No synthetic-checkout probe is connected. |
| Consequence | The routing tree uses Slack group handles, not pager escalation policies. | The sitrep (situation report) covers real-traffic signals only, so quiet-hours degradation may be detected late. |
| Disposition | Scope the key, then regenerate `STACK.md`. | "Accepted for now (Interview, 2026-06-02)." |

The pager gap came out of Phase 0 (Discover), when the probe of the credential partly succeeded. The example treats the working half as no reason to hide the failing half: the 403 is written down as a gap, along with its effect on routing and the action that would remove it.

The synthetic-checkout gap concerns something that was not connected. Its entry proposes no fix. It states the risk of late detection during quiet hours and records that the gap was explicitly accepted at the Interview, which is Phase 2 of the run. The words "for now" and the date keep that acceptance provisional and traceable.